# The Messages usage report in the Claude API

The Claude API endpoint named Get Messages Usage Report, `GET /v1/organizations/usage_report/messages`, summarizes how an organization has used the Messages API. It aggregates usage into time buckets, which are fixed intervals of one minute, one hour or one day.

The endpoint is marked Legacy because it belongs to the legacy Usage and Cost API. A new integration should call `GET /v1/organizations/analytics/usage` in the Usage and Cost Analytics API instead, and an existing integration can be migrated from the Usage and Cost API.

## Choosing the period

One query parameter is required: `starting_at`, an RFC 3339 timestamp. The report returns buckets that start on or after it, and each bucket is snapped to the start of its minute, hour or day in UTC. The optional `ending_at`, also RFC 3339, keeps only the buckets that end before it.

## Choosing the granularity

`bucket_width` sets the size of a bucket and defaults to `"1d"`. `limit` caps how many buckets a response holds, and its default and maximum follow the width:

| `bucket_width` | Default `limit` | Maximum `limit` |
|---|---|---|
| `"1d"` | 7 days | 31 days |
| `"1h"` | 24 hours | 168 hours |
| `"1m"` | 60 minutes | 1440 minutes |

## What is counted

A bucket holds usage items, and each item carries five measurements. Three describe input: `uncached_input_tokens` for uncached input tokens processed, `cache_read_input_tokens` for input tokens read from the cache, and `cache_creation` for input tokens used in cache creation. `output_tokens` counts the tokens generated. `server_tool_use.web_search_requests` counts the web search requests made.